**`text` blocks don't capture everything that Claude writes**

A `text` block is one way Claude's words reach an application on the Claude Messages API, but not the only way. On some models, whatever Claude writes before a tool call, including a call to `wait`, can come back as a `thinking` block. On those models the block is empty at the default `thinking.display`. Async tools make this matter, because Claude can report on one finished call and then call `wait` for another, which puts the report before a tool call.